While reconciling vendor records, a finance administrator at a logistics company notices that the tax number stored for the company's Claude Console organization is an old one. The engineer who originally signed up suggests creating a fresh organization with the right number.

Starting over is unnecessary, because a tax or VAT ID can be added or updated on a Claude Console organization that already exists. The procedure has four steps:

1. Log in to the API Console account.
2. Go to the Organization page at platform.claude.com/settings/organization.
3. Enter or modify the tax or VAT ID as needed.
4. Click "Save changes" when finished.

The same steps cover both cases: replacing an ID that was entered earlier, and adding one that was never entered during sign-up.